"You can search for tools to interact with Slack, GitHub, and Jira." A system prompt line like this tells Claude which categories of tools exist in a catalog, and adding one is a recommended optimization for the Claude API tool search tool. A companion practice concerns the busiest tools: the 3–5 used most often should be left without `defer_loading: true`, so that their definitions load up front.